**One server won't show its saved sessions**

Samir's platform team added a new Linux server, and engineers reach it through SSH remote sessions in Claude Desktop on devices that send requests straight to Amazon Bedrock. On the older servers, `/resume` lists saved Claude Code sessions. On the new one, it shows `Can't list this host's sessions.`

This message means that the host doesn't hold the session to Amazon Bedrock. The first place for Samir to look is the host's managed settings, to see whether they lack both of these:

- `"parentSettingsBehavior": "merge"`
- an `allowedProviders` list

If that isn't the cause, he checks the log. A similarly worded error, `Sessions on this host can't be listed.`, means something different: the device or the host doesn't qualify, for example because the host runs Windows.